**`marketplace_repo_sign_in_required` and `marketplace_validate_source_not_checked` side by side**

`marketplace_repo_sign_in_required` can appear in a Claude Enterprise Plugins API validation report because GitHub is read anonymously. `validate_repository` reads the repository that way, and both it and `validate_archive` do so for GitHub plugin sources outside the repository, so private ones are reported as not found. `marketplace_validate_source_not_checked` concerns other hosts. Validation does not fetch plugin sources there, normally attaches this warning to the plugin, and leaves the check to the actual synchronization of the marketplace.